The founder of a language-tutoring startup likes how her agent is designed and has no wish to rebuild it. Her trouble is that the monthly bill is high, replies are slow, and she cannot see which calls are responsible.

The Claude API skill `/claude-api cost-optimize` is aimed at this case. Anthropic's October 22, 2026 article on folding subagents says it profiles where an app's calls go and then proposes savings. The options it draws on include prompt caching, trimming unneeded input and output tokens, effort, and model choice. It proposes these one change at a time, which follows the article's wider principle of measuring, changing one thing and keeping what holds up. According to Anthropic, the skill can help bring cost and latency down on a given design, so the founder can apply it to the architecture she already has.